**Claude Desktop's fallback to older preinstalled versions**

Claude Desktop runs the newest older version it accepts when an SSH host with preinstalled programs lacks the device's own version. For Claude Code, the last number of the version can be up to ten below the device's own, and nothing before 2.1.347 qualifies. For the remote server, it must have shipped with a Claude Code version in that range. Claude Desktop 20.3155.0 through 20.12914.0 accept a wider range, 2.1.347 through 2.1.358, but plan for ten in later releases.